**Where do raw video frames actually show up in my code with the Zoom Windows Meeting SDK?**

They arrive in a renderer delegate, a class you write that derives from `IZoomSDKRendererDelegate`. The Windows raw video capture guide in the partner-built Zoom plugin (Anthropic's knowledge-work-plugins repository) overrides three callbacks:

```cpp
class ZoomSDKRendererDelegate : public IZoomSDKRendererDelegate {
public:
    void onRawDataFrameReceived(YUVRawDataI420* data) override;
    void onRawDataStatusChanged(RawDataStatus status) override;
    void onRendererBeDestroyed() override;
};
```

`onRawDataFrameReceived` is the one that gets the video: it is called whenever a new frame arrives, and the frame comes in as a `YUVRawDataI420*`. `onRawDataStatusChanged` is called when the raw data status changes and receives a `RawDataStatus` value. `onRendererBeDestroyed` takes no arguments and runs before the renderer is destroyed.